**Redirect error parameters in Claude Platform OAuth**

The query parameters `error`, `error_description`, `state`, and `iss` carry authorization errors in Claude Platform OAuth, which is a beta service. The authorization server, `auth.claude.com`, adds them to the app's redirect URI, the registered address where the browser returns from the approval page. The values of `error` are the standard OAuth 2.0 codes from RFC 6749, with one exception: `user_profile_already_linked` is not part of that standard.